**Memory tool: memory expiration**

Memory expiration, for the Claude API's memory tool, means removing stale files from the `/memories` directory. The recommended practice is to delete, on a periodic basis, the memory files that have not been accessed in a long time. The signal to watch is how long a file has gone without access. Because the memory tool is client-side, with your application running the file operations and deciding where and how the data is stored, this cleanup is a safeguard that your application is responsible for implementing.